Three weak phrases vanish when a generic sales email is rewritten in brand voice: "I wanted to reach out", "I think our product could be" and "more productive". Removing the first and opening on the point shows the Direct attribute; swapping the second for a bold claim backed by specific data shows Confident; and putting concrete numbers in place of the third shows Data-driven. This is the fictional cold outreach email in before-after-examples.md, from the Brand Voice plugin by Tribe AI for Claude Cowork.